**One IAM grant for every agent in an organization**

Granting a Google Cloud role agent by agent is unnecessary when all of an organization's Claude Tag agents should have it. Two steps cover them at once. First, on the provider in the workload identity pool, map `attribute.org` from `assertion.tenant`, which exposes the organization ID from each token. Second, grant the role to the member below, substituting your own project number, pool ID, and organization ID for the example values. This member is the `attribute.org` principal set:

```text
principalSet://iam.googleapis.com/projects/123456789/locations/global/workloadIdentityPools/claude/attribute.org/<your organization ID>
```